`client.messages.countTokens` is the Anthropic TypeScript SDK method for the Claude API's token counting endpoint. It is awaited and takes an object with `model` and `messages`, where `model` should be the same ID used for inference because counts are model-specific. The count is read from `.input_tokens` on the result. With `client` as the SDK client and both variables defined:

```typescript
const result = await client.messages.countTokens({model, messages});
console.log(result.input_tokens);
```